The Illinois table in `legal-clinic/references/plausibility-bands/IL.md`, part of Anthropic's Claude for Law School Clinics plugin, is a template of `[FILL IN]` rows that the clinic's supervisor is to complete and confirm. Its rows cover the answer to a complaint, the eviction (forcible entry and detainer) response, notices for nonpayment of rent and breach of lease, Chicago RLTO security-deposit return, the small claims answer, the civil notice of appeal, three statutes of limitations, and an Illinois Human Rights Act lawsuit after an IDHR right-to-sue.